`text_editor_20250728` is the version of the text editor tool to move to when migrating Messages API code from Claude Haiku 3.5 or Claude Haiku 3 to Claude Haiku 5.5. Its tool name is `str_replace_based_edit_tool`. This version has no `undo_edit` command. The change applies only to code that uses the text editor tool.

```text
Tool version: text_editor_20250728
Tool name:    str_replace_based_edit_tool
```